# Questions About Running commerce-agents on the Claude 5.5 Models

The anthropics/commerce-agents repository defaults to `claude-sonnet-5-5` for its shopping agent and `claude-opus-5-5` for its merchant agent. These answers follow its deployment guide.

**Where does per-request context go?**
On a 5.5 model it travels as a system message that stays in the stored conversation. Earlier models receive it as a second system block.

**Are the grounding gates active?**
Not on the 5.5 models. Both the grounding gates and the merchant agent's staging reminder are off there, and both are on for earlier models.

**When does the reply's text arrive?**
A 5.5 model produces it in its own round, after the components. With an earlier model the order is reversed: the text precedes the components, and the chips end the turn, a behavior named `close_on_presentation`.

**How long can a session get?**
In the Messages API runtimes, the stored conversation on a 5.5 model is append-only and is never trimmed, so the session runs on the model's context window. The turn that hits the window finishes with a notice to start a new conversation. A longer one is refused by the API.

**Do all runtimes need a long-session setting?**
No. `clear_tool_results_above_tokens`, the field that turns on server-side clearing of old tool results, serves the Messages API runtimes. The Agent SDK and Managed Agents perform their own compaction of long sessions and need nothing set.

**What happens to old sessions when the prompt or tools change?**
The thinking that 5.5 models sign also covers the system prompt and the tool list, so the API can refuse stored `thinking` blocks after a release alters either. The same risk applies to a conversation that an earlier model compacted and that comes back to a 5.5 model. In both cases, start a new session or drop those blocks.